To swap in its own "paused" banner, a game localization tool compares the last block of cut-off `claude-opus-5-5` responses against a fixed sentence. The match worked until the team moved thinking `display` to `"titles"`.

When a Claude API response stops on `max_tokens`, `model_context_window_exceeded` or `stop_sequence` shortly after a tool call or result, its last block can be a progress update, a `thinking` block standing in for unfinished work. Its text depends on `display`. With `"updates"` (beta `thinking-display-updates-2026-08-18`) or `"summarized"`, it is exactly `This part of the response was interrupted before it finished.` With `"titles"`, a newline follows that text. With `"omitted"`, it is empty, so text matching can't find it.

Stripping the newline in Python fixes the comparison:

```python
MARKER = "This part of the response was interrupted before it finished."
interrupted = block["thinking"].rstrip("\n") == MARKER
```

Resumable Messages, when on, produces no such block.